**`IZoomVideoSDKLiveStreamHelper` (Zoom Video SDK for Linux)**

`IZoomVideoSDKLiveStreamHelper`, returned by `getLiveStreamHelper()`, is the Live Stream Helper and handles RTMP live streaming. The partner-built Zoom plugin's singleton-hierarchy guide (anthropics/knowledge-work-plugins) checks that `canStartLiveStream()` returns `ZoomVideoSDKErrors_Success` and then calls `startLiveStream()` with three arguments: the RTMP URL, the stream key and the broadcast URL. `stopLiveStream()` ends the stream and `isInLiveStreamingMode()` checks status. For status changes, implement `onLiveStreamStatusChanged()` in the delegate.

```cpp
IZoomVideoSDKLiveStreamHelper* stream = video_sdk_obj->getLiveStreamHelper();

ZoomVideoSDKErrors canStream = stream->canStartLiveStream();

if (canStream == ZoomVideoSDKErrors_Success) {
    stream->startLiveStream("rtmp://...", "stream-key", "broadcast-url");
}
```